**Is clicking "Accept terms" for Enterprise Frontier Safeguards harmless until I actually enable a workspace?**

No, acceptance has effects of its own, beyond the workspaces you intend for Enterprise Frontier Safeguards (EFS, in beta). On Claude Models on Google Cloud (Anthropic managed), accepting does the following:

- It turns on the Compliance API, which starts recording activity. This covers your organization and every other eligible organization linked to your Verification Portal profile. An organization linked to that profile after you accept can get the Compliance API too.
- It enables an Organization Admin to turn off Anthropic Human Review.

Review which organizations are linked to your profile first, because you can't turn the Compliance API off yourself in a Claude Console organization that has EFS.